**A colleague said Enterprise Frontier Safeguards can now be offered by companies other than Anthropic. Is that open to anyone on Claude Platform?**

It isn't open to everyone. On December 17, 2026, approved companies became able to offer Enterprise Frontier Safeguards (EFS) to their own customers. Two conditions apply. The company doing the offering has to be approved, and the customers who receive EFS have to be eligible. A company without approval isn't covered by this change, and an approved company can extend EFS only to the eligible part of its customer base.

Offering EFS was launched in beta. Before you plan around it, also check that EFS is available on the platform that you use.